`/v1/memory_stores` is the route family for Claude Managed Agents memory stores, and on Claude Platform on AWS six IAM actions in the `aws-external-anthropic` namespace guard it:

- `CreateMemoryStore`: `POST /v1/memory_stores`
- `ListMemoryStores`: `GET /v1/memory_stores`
- `GetMemoryStore`: `GET /v1/memory_stores/{id}`
- `UpdateMemoryStore`: `POST /v1/memory_stores/{id}`
- `ArchiveMemoryStore`: `POST /v1/memory_stores/{id}/archive`
- `DeleteMemoryStore`: `DELETE /v1/memory_stores/{id}`

In CloudTrail, all memory store routes carry the Data event type, which sets them apart from vault and webhook routes, both of which are Management events.